**`agent.message` and its `content` blocks**

An `agent.message` event holds the agent's output in the event stream of a Claude Managed Agents session (beta, `managed-agents-2026-04-01`). Its `content` field is an array of blocks, not a bare string. A text block has `"type":"text"` and puts the words in `text`. Alongside `content`, the event has the usual `type`, `sevt_`-prefixed `id` and `processed_at` fields.

```
event: agent.message
data: {"type":"agent.message","id":"sevt_...","content":[{"type":"text","text":"I'll review..."}],"processed_at":"..."}
```